Around fifty cases, with five or more trials for each configuration, is how much evidence a Claude API cost change needs before production traffic moves to it. Day-to-day decisions about individual levers can use fewer cases, on the condition that the runs are repeated until the difference stands out from noise. What neither setting allows is keeping or discarding a change because one case moved. That prohibited basis for a decision is called a one-case swing.